**How to tell that a Claude Managed Agents turn was refused (TypeScript)**

Suppose your app shows a progress indicator while a Claude Managed Agents session works, and you want it to switch to a "request declined" notice when the turn ends in a refusal. A refusal is a decline by a safety classifier, as opposed to Claude saying no in ordinary text. Three steps cover the detection.

1. **Watch for `session.status_idle`.** A refusal stops the turn in progress and puts the session into the idle state. The `session.status_idle` event is where the platform reports it.
2. **Read two fields.** Look at `stop_reason.type` and at `stop_details.type`. If one of them equals `refusal`, the turn was refused. They don't have to agree, since a refusal can show up in only one of the two.
3. **Join the checks with OR.** An AND, or a test of a single field, lets some refusals pass as normal turns.

The function below takes the parsed body of an idle event. Its local type lists only the two fields that the check needs.

```typescript
type IdleFields = {
  stop_reason?: { type?: string } | null;
  stop_details?: { type?: string } | null;
};

function turnWasRefused(idle: IdleFields): boolean {
  return (
    idle.stop_reason?.type === "refusal" ||
    idle.stop_details?.type === "refusal"
  );
}
```

The optional chaining on `stop_details` is needed because that field is `null` whenever a turn wasn't refused. Reading `.type` on it directly would throw on every ordinary turn. When the function returns `true`, stop the indicator and show the notice, because the refused turn is over.